A procurement manager's company has used the Claude Team plan for a year, and the head of IT is asking to move up a tier. He wants to know what the change would add.

The Claude Enterprise plan includes everything in the Team plan, Claude Code among it, plus advanced security, data and user management. Anthropic lists these additions:

- Claude Security for managed vulnerability scanning (beta)
- Group spend limits and role-based permissions
- SCIM, audit logs and the Compliance API
- Custom data retention controls
- Network-level access control and IP allowlisting

Usage limits apply, and Anthropic notes that price and plans are subject to change at its discretion.